**What's the full deny list for making telemetry destinations unwritable on Claude Platform on AWS? I'd like to avoid missing one.**

Six IAM actions cover every write route under `/v1/organizations/telemetry_destinations`. Deny all of them by name:

```text
aws-external-anthropic:CreateAccountTelemetryDestination
aws-external-anthropic:UpdateAccountTelemetryDestination
aws-external-anthropic:DeleteAccountTelemetryDestination
aws-external-anthropic:TestAccountTelemetryDestination
aws-external-anthropic:AddTelemetryDestinationWorkspace
aws-external-anthropic:RemoveTelemetryDestinationWorkspace
```

Verb wildcards leave a gap here. A policy that denies `aws-external-anthropic:Create*`, `Update*` or `Delete*` still allows a principal to add workspaces to a destination and remove them from it, because those two action names begin with `Add` and `Remove`. The removal route uses the HTTP `DELETE` method, but IAM wildcards match the action name, so `Delete*` doesn't catch it. The test action begins with `Test` and also has to be listed separately.